**`~/.claude/statusline.sh` on Windows with Git Bash**

`"command": "~/.claude/statusline.sh"` in the `statusLine` setting runs a Bash script directly as the Claude Code status line on Windows, provided Git Bash is installed. The script below reads the JSON session data from stdin, extracts `cwd` and `display_name` with `grep` and `cut`, reduces the path to its folder name, and prints the line that appears in the bar at the bottom of Claude Code.

```bash
#!/usr/bin/env bash
input=$(cat)
cwd=$(echo "$input" | grep -o '"cwd":"[^"]*"' | cut -d'"' -f4)
model=$(echo "$input" | grep -o '"display_name":"[^"]*"' | cut -d'"' -f4)
dirname="${cwd##*[/\\]}"
echo "$dirname [$model]"
```